After rewriting the paging code in an airline's nightly cost loader, an engineer worries that some rows silently went missing. The loader uses the Usage and Cost Analytics API grouped by project and project tag (a label such as `cost_code` on a claude.ai project), in beta for Claude Enterprise organizations with access to project tags.

The same request without either group-by value makes a good control. It returns one row totaling the entire range. In Python:

```python
import anthropic

client = anthropic.Anthropic()

for row in client.beta.organization.analytics.cost.list(
    starting_at="2026-11-01T00:00:00Z",
    ending_at="2026-12-01T00:00:00Z",
    limit=1000,
):
    print(row.cost.amount)
```

He then sums `amount` over every row of every page in the grouped report. The two figures should agree except for rounding in the last few decimal places. A wider gap needs investigating. Amounts are decimal strings in cents.